**Q: Minimum versions for the Claude Code HIPAA settings example?**

There are two minimums, depending on where the sessions run. Claude Code itself has to be v2.1.285 or later. For the Code tab and Cowork, Claude Desktop has to be v2.19675.0 or later.

Both numbers come from `examples/settings/README-hipaa.md` in the anthropics/claude-code GitHub repository, which describes sample `managed-settings.json` and `managed-mcp.json` files for an organization with the HIPAA configuration applied. The Claude Desktop version is relevant because the sample settings file governs local sessions in the Code tab and, by default, Cowork, as well as Claude Code.